A property manager's app sends tenants' photos of leaks and broken fixtures to the Claude API for sorting. Dana, its developer, uploads each photo straight from the phone at full size, along with a prompt that still holds instructions for a billing feature this task never touches. Responses start more slowly than she would like.

Her first step is trimming, which means removing the parts of the prompt that the task doesn't use. The billing instructions can go. Images count too: a larger image costs more tokens and takes longer to process, so she should resize each photo to the resolution the task needs before sending it.

Sending fewer tokens can lead to an extra call or more tokens downstream. Dana should compare the trimmed and original inputs on her eval before she settles on one.